An outside litigator is told that her client's in-house team will send over a Claude-generated summary of a subpoena, and she wants to know what it will contain before their call.

The file is `triage.md`, built from the template in the subpoena-triage skill of Anthropic's claude-for-legal litigation-legal plugin. A header gives the slug (the subpoena's short identifier), date served, entity served, incoming file and classification, which is one of third-party-docs, third-party-depo, party, CID (civil investigative demand) or grand-jury. Twelve sections follow in order: key fields, categories sought, custodians and systems likely implicated, portfolio cross-check, scope and burden analysis, privilege analysis, objections framework, compliance plan, deadlines, immediate actions, recommendation, and citation verification. For the call, she can go straight to the deadlines and objections framework, then read the recommendation to see the proposed posture.